# Two Ways to Make a Prompt for Claude Specific

Few changes improve Claude's results as reliably as stating precisely what you want. A prompt that supplies clear guidelines or steps steers Claude toward a particular kind of output, while a prompt that supplies neither hands every decision to the model's interpretation.

Consider the request "write a short story about a character who discovers a hidden talent." Nothing in it fixes the length, so the story could come back at 200 words or at 2,000. The cast could be a single character or five. The tone could lean toward comedy or toward drama. Each of these outcomes satisfies the request, which means the writer cannot predict which one will arrive.

Two main approaches remove this uncertainty: quality guidelines and process steps. Professional applications often combine them in one prompt.

**Quality guidelines** are a list of qualities that the finished output should have. They control attributes of three kinds, illustrated here with the short story:

| Kind of guideline | Example |
|---|---|
| Length constraint | Keep under 1,000 words |
| Structural requirement | Include a clear action that reveals the character's talent |
| Content specification | Include at least one supporting character |

**Process steps** are specific steps that the model is told to follow. They lead Claude to think through different options and considerations first, and only then to generate the final response.

The distinction is one of target. Quality guidelines describe the result, and process steps describe the route to it.